Diego's report on a popular sales Plugin always shows exactly 20 recipients, although the owner insists she shared it with far more people in their Claude Enterprise organization.

He is reading only the first page. List Plugin Shares in the Plugins API is paginated. The `limit` query parameter sets items per page, defaults to `20`, and ranges from `1` to `100`. The response holds a `data` array of shares and a `next_page` value that is a string or null. To get the following page, Diego passes that token as the `page` query parameter, which has a maximum length of 2048.

```bash
curl "https://api.anthropic.com/v1/organizations/plugins/$PLUGIN_ID/shares?limit=100&page=page_MjAyNi0wOS0xNlQxNDowNTowOVo" \
    -H 'anthropic-version: 2026-10-21' \
    -H "Authorization: Bearer $ANTHROPIC_API_KEY"
```

His script should repeat the call with each new token until `next_page` is null.